**When removing a project tag can't be reversed**

Putting a label back on a claude.ai project is impossible in one case: the tag key (the category, such as `cost_code`) or its value (such as `CC-4410`) has been archived. An archived tag key or value can't be set again, so removing such a tag through the beta Admin API for Claude Enterprise is a one-way step. To tell whether a listed value is archived, look for a timestamp rather than `null` in its `archived_at` field.